**Putting live command output into a Claude Code skill**

A skill that reviews uncommitted work, such as `summarize-changes`, should read the real diff instead of inferring changes from whichever files are open. Claude Code allows this with a line in `SKILL.md` made of an exclamation mark and a backticked command:

```markdown
!`git diff HEAD`
```

The command executes first and its output takes the line's place, so the instructions reach Claude with the current diff already inlined. This mechanism is called dynamic context injection.